# How to Work Through a Scaffold from `/legal-clinic:memo`

These steps are for a clinic student who has just received output from the memo skill of the legal-clinic plugin, part of Anthropic's claude-for-legal repository on GitHub.

1. **Read the banner first.** The output opens with "AI-ASSISTED SCAFFOLD — THE ANALYSIS IS YOURS TO WRITE". It explains that each `[RESEARCH NEEDED]` and `[STUDENT ANALYSIS]` block is a prompt to answer, not a placeholder to delete, and that the thinking happens when you fill those blocks in.

2. **Learn the layout.** The Case Analysis Memo begins with a Bottom line, which is one of three things: take the case, decline because of X, or need more info on Y with a next step. Issues Presented follows. Each issue then gets its own Rule, Application and Conclusion block. The memo continues with Strengths, Weaknesses and Open Questions, followed by a Research gaps summary.

3. **Use the Research gaps summary as your task list.** It gathers every `RESEARCH NEEDED` block from the memo into a single list. Work through the entries systematically; you can run `/research-start`, which gives a research roadmap, on each one.

4. **Check every citation before you use it.** The memo's cite-verification notice states that any suggested framework rules, cases or statutes were generated by an AI model and have not been verified. Before you rely on a citation or include it in client work, run it through Westlaw, CourtListener or your clinic's research platform, confirming both its accuracy and its current good-law status.

5. **Report what remains unchecked.** Flag any unverified citations to your supervisor.